Public scores for a newly released model reveal little about how it handles a particular scientist's tasks, and releases are frequent. A personal benchmark answers the question that matters, whether the new model is better at your work, within minutes. Building one, made of five tasks, is part of the Claude Academy beta course AI Fluency for Scientists, under the heading "Set benchmarks for the progress that matters to you".